**A teammate told me Claude batch jobs always take a full day. Is that right? I'm trying to decide whether to schedule ours overnight.**

That's a mix-up between the typical time and the deadline. The Message Batches API, which processes Claude Messages requests asynchronously, works through each batch as fast as possible, and most batches complete within 1 hour. The 24-hour figure is the outer limit. Results become accessible when all messages have completed or after 24 hours, whichever comes first, and a batch expires if its processing hasn't completed within those 24 hours. Since 1 hour describes most batches and not all of them, leave room in your schedule for the longer case.